`add_user_message(messages, run_tools(parts))` is the line in the Claude Academy Python course on Claude with Amazon Bedrock that adds tool results to the conversation. The inner call, `run_tools(parts)`, executes the tools that Claude requested and returns tool result parts. The outer helper, `add_user_message()`, wraps all of those parts in one user message and adds it to `messages`, the conversation history.

```python
add_user_message(messages, run_tools(parts))
```

After this line, the history holds the back-and-forth that Claude needs for a final response.